**Why does `period_end_utc` sometimes show an hour like 14:00 instead of midnight in my Claude for Government tenant analytics export?**

In the CSV files from the **Analytics** page (beta) in the tenant admin portal, `period_end_utc` is midnight after the last day that the line covers, or the hour that the figures run up to if that's earlier. When your range includes today, the figures haven't reached the next midnight yet, so the column shows the hour they run up to.

The **This table** file is the exception. There, `period_end_utc` is always midnight, so it doesn't tell you which hour today's figures run up to.